**The Tier column in Organization settings > Members**

The Tier column in Organization settings > Members shows each user's seat type on legacy seat-based Claude Enterprise plans, where seats are either Standard or Premium. Only Admins and above can see it. Other users can't see their own seat type anywhere in Claude, so a member who needs to confirm whether their seat is Standard or Premium has to ask an Owner or Admin in the organization.